# Interview practice: an agent with thousands of internal functions

**Prompt to the candidate.** A logistics company wants Claude to work with several thousand tools, plus services exposed by remote Model Context Protocol (MCP) servers. The team uses the Messages API of Claude Platform and wants a fast model with occasional help from a stronger one. What would you propose?

**A strong answer.** "For the catalog, I would use the tool search tool. It lets Claude discover tools and load them on demand, and it is meant for thousands of tools. For the remote services, the MCP connector reaches remote MCP servers from the Messages API, so nobody has to build a separate MCP client. For the model question, the advisor tool lets a faster executor model consult a higher-intelligence advisor model mid-generation."

**Follow-up: how much handler code do those three need?** "None. They are server tools, meaning Anthropic's infrastructure runs them. The full group has six members: web search, web fetch, code execution, advisor, tool search, and the MCP connector. The company's self-defined functions remain client tools, so the application still executes those calls and returns each `tool_result`. I would also mention one exception. Server tool results normally come back directly, unless Claude calls a server tool in the same group of parallel calls as a client tool."

**Follow-up: what if the team adopts Claude Managed Agents?** "Managed Agents brings a built-in toolset that Claude uses autonomously during a session. Custom tools are added there in a way specific to Managed Agents, so I would plan that step separately."

**Weak answers to listen for.** Proposing a hand-built MCP client without mentioning the connector, or budgeting time for an advisor tool handler.